# True or false: six claims about MCP tunnel configuration

Each claim concerns the MCP tunnel stack in Claude Enterprise. `mcp-proxy` is the stack's proxy, which connects to your MCP servers.

**"The proxy settings are where I describe my company's forward proxy."**
False. `routes`, `upstream.allowed_ips`, `upstream.tls.ca_file`, `upstream.tls.include_system_cas` and `log_level` all configure `mcp-proxy`. The dots in those names mark nested keys.

**"A configuration with nothing but `routes` has every required field."**
True. `routes` is the only required field, and it has no default. An `https://` route does add a condition: it needs `include_system_cas: true` or `ca_file`.

**"`https://tickets.corp.example:8443/mcp` is a valid route value."**
False. A route name maps to `scheme://host:port`, and a path isn't allowed. The valid form is `https://tickets.corp.example:8443`.

**"Keys that the proxy doesn't know are skipped."**
False. An unrecognized key prevents the proxy from starting.

**"`log_level` has four values."**
True. They are `debug`, `info`, `warn` and `error`, and `info` is used when the field is left out.

**"Enabling the Helm chart's egress policy always restricts the tunnel pods."**
False. `networkPolicy.egress.enabled: true` works only where the network plugin enforces NetworkPolicy. Where it does, an empty `networkPolicy.egress.mcpServers` list still permits all pods in the release's namespace. Adding one entry switches that allowance off, and from then on the list needs every server that you route to, local ones included.

**Bonus question:** which Helm values handle tainted nodes? The answer is `tolerations`, together with `nodeSelector` when the pods should be kept on those nodes.